**Q: I'm new to Claude Tag. We have lots of Slack channels. Do I need to connect my Bundle to each one separately? And what about group DMs?**

You can attach it once at the workspace level. Attach Bundle, in Anthropic's beta Claude Tag API, attaches a Bundle to either a Slack channel or a Slack workspace:

```
POST /v1/organizations/claude_tag/bundles/{bundle_id}/targets
```

A Bundle attached to a workspace can be used in that workspace and in every channel in it. Two restrictions apply. The channel or workspace must already be set up, because attaching a Bundle never sets a channel up. Group direct messages are excluded: a group direct message takes no Bundle, and a request to attach one to it returns 400.